**Worked example: checking the target in a Key Result**

The metrics-review skill in Anthropic's product-management plugin offers a sample OKR (Objective and Key Results) with the Objective "Make our product indispensable for daily workflows". That sentence names no metric, which fits the skill's definition: an Objective is qualitative, aspirational, memorable, directional and time-bound to a quarter or a year. The numbers belong in the Key Results, which are specific, measurable, time-bound and have clear targets. Two of the sample's Key Results move a metric from a baseline to a target, and the third sets a task completion rate of more than 80% on 3 core workflows.

Take one of them, "Increase D30 retention for new users from 40% to 55%", where D30 retention is the share of users who return after 30 days. The skill lists five inputs for setting a metric target, and each raises a question about the 55% figure.

1. **Baseline.** Is 40% a reliable current value? The skill says a reliable baseline is needed before a target is set.
2. **Benchmark.** What do comparable products achieve? Industry benchmarks provide context.
3. **Trajectory.** Which way is retention already moving? The skill's illustration is that a 6% target is not ambitious for a metric already improving at 5% per month.
4. **Effort.** How much investment stands behind the goal? Bigger bets warrant more ambitious targets.
5. **Confidence.** How confident is the team in reaching the number?

For the last input, the skill recommends setting two figures: a "commit" target held with high confidence and a "stretch" target that is ambitious.